Dmitri maintains tooling for a professional association that runs its webinars through Zoom Events hubs. His tool lists a hub's hosts and also adds or removes them. He typed both permission names with the same prefix and now doubts that he spelled them correctly.

He should check, because Zoom's classic OAuth scopes for hubs are spelled differently for reading and writing. The Zoom plugin's classic scopes reference, in Anthropic's knowledge-work-plugins repository, shows the write scopes in the singular and the read scopes in the plural:

```
zoom_events_hub:write
zoom_events_hub:write:admin
zoom_events_hubs:read
zoom_events_hubs:read:admin
```

The singular write scopes cover creating a new hub host and removing a hub host. The plural read scopes cover List hubs, List hub Hosts and List hub videos. Dmitri's tool does both jobs, so it needs one scope with `hub` and one with `hubs`.